A deploy script for an aquarium-maintenance planner switches the agent to a new Claude model, sees no error, and posts "upgrade done" to the team chat. The next morning's sessions fail as soon as they try to produce anything.

In Claude Managed Agents (beta), acceptance of an update doesn't show that the model can be used. Where a model has a data retention requirement that the workspace doesn't meet, the update can still succeed. The problem appears later, as a `session.error` event on sessions when they call the model.

Three checks belong before the update:

- The workspace can use the new model.
- Its rate limits for that model are high enough.
- It meets any data retention requirement that the model has.

The developer can also give a copy of the agent the new model, run typical tasks on it, and watch the event stream for `session.error`.